Suppose an MCP server over a Kafka topic wants exactly-once semantics within a partition, or a change-data-capture server over a database wants causal ordering. The first could hand clients partition offsets as resume positions, and the second could hand out LSNs. Other servers might use timestamps, sequence numbers or a composite of several positions. All of these fit in the same field, the cursor of the Model Context Protocol Events extension (SEP-3415, created 2026-10-05), whose contents are opaque and defined by the server.